Tomasz is writing an onboarding page for a team that mixes MacBooks, Linux workstations and Windows laptops. Everyone works from the command line, and he needs the correct one-liner for each person to get Anthropic's coding agent running there.

Claude Code has four terminal install commands. On macOS or Linux:

```bash
curl -fsSL https://claude.ai/install.sh | bash
```

In Windows PowerShell:

```powershell
irm https://claude.ai/install.ps1 | iex
```

With Homebrew:

```bash
brew install --cask claude-code
```

With WinGet:

```powershell
winget install Anthropic.ClaudeCode
```

Whichever one a teammate picks, the next step is identical: go to any repo and run `claude` to start Claude Code. Tomasz should add one note for people who choose a package manager. Homebrew and WinGet installs do not update automatically, while native installs do so in the background.